**Where the task budget sits on a Java request**

Q: I looked for a top-level `taskBudget` setter on `MessageCreateParams` for Claude. Am I looking in the wrong place?

A: The budget is nested one level down, inside the output configuration. In the Claude API Java SDK you call `.outputConfig(...)` on the request, pass a `BetaOutputConfig`, and set `taskBudget(...)` on that builder using a `BetaTokenTaskBudget`. Task budgets are a beta feature, so the request must go through `client.beta().messages()` with the `MessageCreateParams` class from `com.anthropic.models.beta.messages`. The non-beta package has a class of the same name, so check which one you imported.

```java
.outputConfig(BetaOutputConfig.builder().taskBudget(BetaTokenTaskBudget.builder()...))
```